A human reviewer who "rarely" changes an AI system's output is rubber-stamping it and is not really reviewing it. That position belongs to `aia-generation`, the AI impact assessment skill in the AI Governance plugin of Anthropic's claude-for-legal repository. Where a system has human review, the skill has Claude ask at intake how frequently the person alters the output, and the skill reads that particular answer as approval without real review.